**Q: What topics does the Zoom plugin's `scribe` skill cover, and which phrases bring it up?**

The `scribe` skill, part of the partner-built Zoom plugin for Claude in Anthropic's knowledge-work-plugins repository, is a reference for Zoom AI Services Scribe in five areas:

- synchronous transcription of a single file
- asynchronous batch jobs
- browser microphone pseudo-streaming, done through repeated short file uploads
- batch status updates driven by webhooks
- Build-platform JWT generation and credential handling

Its listed trigger phrases include "zoom scribe", "transcribe audio file", "transcribe video file", "batch transcription", "fast mode transcription" and "build platform jwt". The remaining two are "scribe" and "ai services scribe".